**Q: Our drives are full of copies and of files that just happen to have "brand" in the name. Will the Brand Voice plugin filter that noise out during discovery?**

The triage step of the discover-brand skill, in Tribe AI's Brand Voice plugin for Claude Cowork, has three exclusion criteria. It drops anything with a ranked score below 0.1, where the ranked score is the weighted composite multiplied by the category's trust weight. It drops clearly irrelevant results, such as a hit where "brand" is used in a product name rather than in brand guidelines. It also drops duplicate content that has already been captured from another platform, so a document collected once isn't taken again from a second location.